Deep search, log analysis and dependency audits are side tasks that Anthropic suggests running apart from the main Claude Code session, as it does for work done in parallel. The task gets a separate context window, and the main session receives just a final message made of a summary and metadata. Until a call through the Agent tool, nothing beyond a name, description and tool list has been loaded. This mechanism is the subagent.